Version 1.64.0 of the Anthropic Ruby SDK is the minimum release for using the Claude Files API in its non-beta form. The Files API stores uploaded files so that messages can refer to them by ID. With 1.64.0 or any later version, Ruby code calls `client.files` directly and sends no beta header. A project on an earlier release has to upgrade the SDK before it adopts this form.